An IT manager wants a weekly slide titled "answers delivered to staff" and plans to use the request count from his organization's usage data. He also wants a second line for web searches.

The Claude for Government Analytics API, which is in beta, has a `requests` field in both its usage rows and its cost rows, but it doesn't measure successful answers. It counts requests that reached Claude, including ones that were canceled and ones that ended in an error. The accurate title for his slide is "requests that reached Claude".

The web search line won't work. Usage rows contain a `server_tool_use` object, and its `web_search_requests` value is `0`:

```json
"server_tool_use": {
  "web_search_requests": 0
},
"requests": 124
```

He keeps the request count under the corrected label and drops the search line.